**Runbook: moving Claude Code from federation variables back to a claude.ai login**

**Background.** Claude Code can authenticate through Workload Identity Federation (WIF) using environment variables. It treats federation as configured only when two variables are present together: `ANTHROPIC_FEDERATION_RULE_ID` and `ANTHROPIC_ORGANIZATION_ID`. Other WIF variables, `ANTHROPIC_IDENTITY_TOKEN_FILE` among them, are read so that Claude Code can exchange your identity token. The pair ranks above a claude.ai login.

**When to run this.** Use these steps when you want a feature that needs your claude.ai login, such as `/schedule` or claude.ai connectors. Such features stay unavailable for as long as federation variables or an Anthropic profile (a named credential configuration file) supply the credential.

**Steps.**

1. In the shell where you start Claude Code, unset one of the two federation variables. Either is enough.

   ```bash
   unset ANTHROPIC_FEDERATION_RULE_ID
   ```

2. If a named profile is in play, unset its variable in the same shell.

   ```bash
   unset ANTHROPIC_PROFILE
   ```

3. Remove the variable from every other place that sets it. Check `~/.zshrc` and `~/.claude/settings.json`, for example.
4. Restart Claude Code.
5. Run `/login` and select your claude.ai account.
6. Run `/status` and look for a `Profile` row.

**If the `Profile` row is still there.** Another profile or federation source remains. Claude Code stops at the first source that is set, so removing one can expose the next, such as the active profile set by the `active_config` file or named `default`. Stop using that source too, restart Claude Code, and run `/login` again.